# Questions and answers: the Claude API wait tool, time limits and prompt caching

The wait tool belongs to async tools, which need a model that supports them. It lets Claude wait for a slow custom tool's result. A running result is the immediate first answer to such a call, and a late result is output sent afterward.

**Can I add the wait tool only when the first slow job starts?**
Adding it later changes `tools`, and that affects both prompt caching and preserved thinking. Declare it on the conversation's first request and repeat it on each later request that sends `tools`:

```json
{ "type": "wait_20261101", "name": "wait", "max_wait_seconds": 600 }
```

**All my jobs have ended. Can I drop the entry now?**
Not if `messages` still contain a running result or a late result. Such a request must have the entry even when every call is over.

**My own tool is already called `wait`. Will it do?**
No. A custom tool with that name isn't the wait tool, and the two can't appear together in `tools`. Rename yours.

**How long may I leave a wait call unanswered?**
Use whichever is smaller: the `timeout_seconds` input that Claude may set on the call, or your `max_wait_seconds`. If both are absent, no limit exists, so think about setting one yourself.

**Does a long wait affect the cache?**
Yes. A wait that outlasts the prompt cache's lifetime loses the cache, so weigh that lifetime when choosing how long to hold.

**Does the limit stop a job that hangs forever?**
It doesn't. The limit applies to a single wait, after which Claude can call `wait` again. Giving up on a call that never finishes requires ending the call.